**An upgrade ticket with one line in it**

A ski resort's guest chatbot checks lift status through a remote tool server. The ticket for this sprint says only "update the old beta header," and the developer wonders whether swapping that string finishes the job.

The chatbot uses Claude's MCP connector, a beta feature that reaches remote Model Context Protocol (MCP) servers directly from the Messages API. Its header, `mcp-client-2025-04-04`, marks a deprecated version, and the migration target is `mcp-client-2025-11-20`. The request body changes too. The deprecated version nested tool settings inside each `mcp_servers` entry:

```json
{
  "type": "url",
  "url": "https://example-server.modelcontextprotocol.io/sse",
  "name": "example-mcp",
  "authorization_token": "YOUR_TOKEN",
  "tool_configuration": {
    "enabled": true,
    "allowed_tools": ["example_tool_1", "example_tool_2"]
  }
}
```

So the ticket has two parts. The developer changes the header, then removes each `tool_configuration` object and expresses its settings as an MCPToolset, an object with `"type": "mcp_toolset"` in the `tools` array.